**Q: Can my MCP server just wait for the user's answer after asking for input, and treat anything else as impossible?**

It can't. Under the Model Context Protocol 2026-07-28 specification, servers SHOULD NOT assume that an elicitation, a request for user input made through the client, will always succeed. They MUST handle three other outcomes: the user declines, the user cancels, or the client fails to process the request.

The `action` field of the response is `"accept"`, `"decline"` or `"cancel"` in both form and URL modes. A decline is an explicit refusal, after which you might offer alternatives:

```json
{
  "action": "decline"
}
```

A cancel means dismissal without a choice, such as closing the dialog, and you might prompt again later.